**Glossary: terms you meet after a dream finishes**

These entries cover dreams in Claude Managed Agents, available in research preview on the Claude API. A dream rebuilds an agent's memory store from that store plus past session transcripts. Code is for the Python SDK, which sets the `dreaming-2026-04-21` beta header on dream calls.

**`outputs`** (`Outputs` in C# and Go). The array that names what the dream produced. Its `memory_store` entry points to a fully populated store once `status` is `completed`:

```python
output_store_id = next(
    output.memory_store_id for output in dream.outputs if output.type == "memory_store"
)
```

**Output store.** An ordinary memory store in your workspace. Inspect it in the Claude Console or with the Memory Stores API. Its creation costs you nothing on the input side, since a dream neither deletes nor edits its inputs.

**Using the output.** Attaching the store to a session, as a replacement for the input store or in addition to it:

```python
session = client.beta.sessions.create(
    agent=agent_id,
    environment_id=environment_id,
    resources=[{"type": "memory_store", "memory_store_id": output_store_id}],
)
```

**Discarding the output.** Deleting or archiving that memory store.

**Archived dream.** A `completed`, `failed` or `canceled` dream on which `client.beta.dreams.archive(dream.id)` was called. It gains an `archived_at` value, keeps its `status`, and stays readable by ID. The step cannot be undone, and repeating it is an idempotent no-op.

**Default list.** The result of `client.beta.dreams.list(limit=20)`: the workspace's non-archived dreams, newest first.

**`include_archived`** (`IncludeArchived` in C# and Go). Set to `true`, it brings archived dreams back into the list.

**`limit` and `page`** (`Limit`, `Page` in C# and Go). The page size, 20 by default and 100 at most, and the cursor for paginating.